**I'm sizing batches for a job that walks a memory store with the Claude API. What page size can I get from List Memories, and why would `limit=100` give me fewer than 100 memories?**

The `limit` query parameter of List Memories (`GET /v1/memory_stores/{memory_store_id}/memories`, beta) sets the maximum number of items per page. It accepts 1 to 100 and defaults to 20.

Two rules can leave you with fewer memories than you asked for. With `view=full`, which includes each memory's `content`, a page holds at most 20 items, so a higher `limit` doesn't enlarge it. The limit also counts items of both kinds: `memory` objects and `memory_prefix` directory markers, which appear when you set `depth`. A page of 100 items that contains 30 markers holds only 70 memories.